# Worked example: fixing Error 2 when rendering remote video in the Zoom Video SDK for Windows

A developer wants each remote participant's video drawn into a window, identified by its handle `hwnd`. The first attempt subscribes as soon as someone joins:

```cpp
void onUserJoin(IZoomVideoSDKUserHelper* helper, IVideoSDKVector<IZoomVideoSDKUser*>* userList) {
    for (int i = 0; i < userList->GetCount(); i++) {
        IZoomVideoSDKUser* user = userList->GetItem(i);
        // ERROR: Video may not be ready yet!
        user->GetVideoCanvas()->subscribeWithView(hwnd, aspect, resolution);
    }
}
```

This produces Error 2, named Internal_Error. The Zoom plugin's Windows Video SDK reference marks the cause as a critical timing rule: a user's video may not be ready at join time, so the subscription belongs in `onUserVideoStatusChanged` rather than `onUserJoin`.

The corrected handler moves the call and adds checks:

```cpp
void onUserVideoStatusChanged(IZoomVideoSDKVideoHelper* helper, 
                               IVideoSDKVector<IZoomVideoSDKUser*>* userList) {
    IZoomVideoSDKUser* myself = sdk->getSessionInfo()->getMyself();
    
    for (int i = 0; i < userList->GetCount(); i++) {
        IZoomVideoSDKUser* user = userList->GetItem(i);
        if (user == myself) continue;  // Skip self
        
        // Check if video is actually on
        IZoomVideoSDKRawDataPipe* pipe = user->GetVideoPipe();
        if (pipe) {
            ZoomVideoSDKVideoStatus status = pipe->getVideoStatus();
            if (status.isOn) {
                // NOW it's safe to subscribe
                IZoomVideoSDKCanvas* canvas = user->GetVideoCanvas();
                canvas->subscribeWithView(hwnd, aspect, resolution);
            }
        }
    }
}
```

Three conditions now guard the subscription. The user must not be the local user, the pipe must exist, and `isOn` must be true.

The pipe here is an `IZoomVideoSDKRawDataPipe`, whose main job is supplying raw YUV420 frames for custom processing. An app that wants those frames starts them with `subscribe(resolution, delegate)` and ends them with `unSubscribe(delegate)`. This handler uses only its third method, `getVideoStatus()`, and leaves the rendering to the canvas.